Back from a long holiday, a game developer named Henrik opens Claude Code to continue a refactor, and his first prompt is met with a complaint about his login. He considers reinstalling the tool.

Claude Code reports an expired, time-limited or rejected login with authentication messages that name the command to run:

```
Login expired · Please run /login
Login reached its time limit · Please run /login
Claude login not accepted · Run /login, then try again
```

In each case Henrik runs `/login`, and for the third message he then tries his request again. One caution applies to anyone signed in through the Enterprise Admin Console: logging in to another account with `/login` replaces that sign-in. A message such as `Not logged in · Run /status for details` calls for `/status` before `/login`.